The redesigned Claude Code desktop app became available on April 14, 2026. Anthropic offered it to all Claude Code users on the Pro, Max, Team and Enterprise plans, and via the Claude API. New users download the app, while those who already have it installed get the redesign by updating and restarting.